**Glossary: four access-control terms for Claude Platform on AWS**

IAM actions for Claude Platform on AWS carry the prefix `aws-external-anthropic`, and the service's resource type is the workspace. The terms below mark places where a wildcard grants less than it seems to.

**Account-scoped action.** An action, such as `CreateWorkspace` or `ListWorkspaces`, that a workspace ARN cannot scope. A statement that pairs `aws-external-anthropic:*` with one workspace ARN silently loses these actions. The encryption key actions and the account-scoped telemetry destination actions drop out the same way.

**`AssumeConsole`.** The action a principal needs in order to open the Claude Console. `AnthropicFullAccess` has it through `aws-external-anthropic:*`, `AnthropicLimitedAccess` has it only under a condition, and a custom policy can grant `aws-external-anthropic:AssumeConsole` by name. It does not bind to a workspace ARN. The per-customer isolation policy, which allows `aws-external-anthropic:*` on a single workspace, therefore gives no console access, and a role limited to one workspace should not have it.

**`CallWithBearerToken`.** A route-less action that permits authentication with an API key. All five AWS managed policies carry it. Three list it outright: `AnthropicSelfHostedEnvironmentAccess`, `AnthropicInferenceAccess` and `AnthropicReadOnlyAccess`. `AnthropicLimitedAccess` inherits it from the inference action set, and `AnthropicFullAccess` gets it from its wildcard.

**Read wildcards.** The pair `Get*` and `List*`, included in `AnthropicReadOnlyAccess`, `AnthropicInferenceAccess` and `AnthropicLimitedAccess`. They make every API resource readable with a single exception, the resources under Safety Cases. When a principal should read less, swap the managed policy for a custom one that lists just the actions it needs.